Most events sent to a Claude Managed Agents session can wait in line behind earlier events, and during that wait their completion timestamp, `processed_at`, reads `null`. A few are handled as soon as they are received, so the echoed copy has the timestamp filled in from the start. The types that behave this way are `user.tool_result`, `user.custom_tool_result` and `user.define_outcome`.